Diego, a platform engineer at a game studio, finds that the note attached to a release bot describes a project cancelled long ago. He wants it gone entirely, while on another bot he wants to write a long handover note.

Both jobs use the optional `description` body parameter of the Claude API's Update Service Account endpoint, `POST /v1/organizations/service_accounts/{service_account_id}`. It takes a string or null and behaves in three ways. A string, up to a maximum length of 2000, replaces the current description. Omitting the parameter leaves the description as it is. Sending `null` clears it:

```json
{"description": null}
```

A cleared description is stored as an empty string, so any of Diego's tooling that checks for a blank note should expect `""`. The request needs an OAuth access token with the `org:admin` scope.